**Help-desk reply: "I copied the ID from my browser. Is it the right one?"**

Thanks for writing. You want to put a project tag, a label such as `cost_code` set to `CC-4410`, on a claude.ai project through the Admin API, which is in beta for eligible Claude Enterprise organizations. Whether your browser shows a usable ID depends on the kind of project you opened.

The API can't find the project for you. The project tag endpoints offer no list of projects, so every request has to arrive with an ID that you obtained elsewhere.

*If the project is one ongoing conversation in which Claude coordinates related work,* it belongs to the new projects experience, and its ID begins with `chan_`. Your browser has what you need. Take the part of the URL that follows `/project/` and stop at the question mark if there is one. Being able to open the project is all the access that this requires. Use the `chan_` ID in the same position where tag examples show a `claude_proj_` ID.

*If the project bundles a set of chats,* it's a classic project. The identifier in its URL isn't the one that the tag endpoints use. You need its `claude_proj_` ID, which you can get in three ways:

1. a CSV export in claude.ai
2. the Analytics API (the Admin API key needs the `read:analytics` scope)
3. the Compliance API

You also mentioned that your team may upgrade the project soon. Upgrading a classic project to the new projects experience produces a project with an ID of its own, and new work runs there. After the upgrade, open that project and copy its `chan_` ID from the URL.